Tomasz maintains `secrets-vault`, a Claude Code plugin that three other teams build on. One of those teams pinned it with `{ "name": "secrets-vault", "version": "~2.1.0" }` and asks him what he has to do on his side for the pin to work. So far he has only bumped the number in `plugin.json` and pushed commits.

What he needs is release tags. A version constraint, meaning a semantic-version range that a dependent plugin declares, resolves against git tags on the repository that hosts the dependency. Anyone who maintains a plugin that others depend on with a constraint should therefore tag each release so those constraints can resolve.

Tomasz can create and push the tag from the plugin directory, with an `origin` remote configured, by running `claude plugin tag --push`, which produces a tag such as `secrets-vault--v2.1.0`.